Enabling `resumption` on a Claude API request changes the recovery path after a refusal: you resume on another model, and the fallback credit beta issues no token. There is likewise no token if the model lacks fallback credit support, if the request was batched, or if a tool call that failed to match your schema preceded the refusal. In each of these cases, `fallback_has_prefill_claim` and `stop_details.fallback_credit_token` come back as `null`.